**After adding a connector in Claude Tag, do we have to abandon our ongoing Slack thread and start over? I remember needing a fresh thread when we added a plugin.**

Not if the connector uses a key or token. A connector gives Claude its own credential for one of your tools, and one based on a key or token works even in a thread that started before it was added. New threads pick up new connectors on their own, with no extra step.

Your memory of plugins is correct, because they follow a different rule. Adding or removing plugins and skills affects new threads only, and a running thread keeps the set it began with. If you added a plugin along with the connector, start a fresh thread to get the plugin.